Two ways of reaching Claude on Bedrock appear in a car-rental company's design notes, and the engineer building its damage-report summarizer assumed that they carry the same models. She wants one that reasons only on the disputed reports.

That capability is adaptive thinking, in which Claude decides per request whether and how long to think. The lists differ. Through the Messages API, Amazon Bedrock supports it on:

* Claude Fable 5.1 and 5
* Claude Mythos 5.1 and 5
* Claude Opus 5.5, 5, 4.8 and 4.7
* Claude Sonnet 5.5 and 5
* Claude Haiku 5.5

Amazon Bedrock (bedrock-runtime) drops Claude Mythos 5 from that set and adds six: Claude Fable 5.2, Claude Mythos 5.2, Claude Opus 5.6, Claude Opus 4.6, Claude Sonnet 5.6 and Claude Sonnet 4.6. If she picks Claude Sonnet 5.6, bedrock-runtime is the one that lists it; for Claude Mythos 5, it is Amazon Bedrock.